**Tried /skill-doctor from my phone and got "Skill usage reports are not available on this connection." Bad signal?**

Your signal isn't the issue. You were connected to a Claude Code session over Remote Control, from a phone or browser, and Claude Code doesn't deliver the `/skill-doctor` skill usage report over Remote Control. It answers with `Skill usage reports are not available on this connection.` in place of the report. Go to the machine where the session is running and type `/skill-doctor` in the terminal there. Alternatively, on that same machine, run it from the shell:

```bash
claude -p "/skill-doctor"
```